**Choosing the right customer token for an agent sandbox**

Suppose code in an agent's sandbox sends your back end a value naming the customer it works for. With Linked billing on the Claude Platform OAuth beta, don't use that value to select an OAuth access token. Each sandbox should receive only the token that bills the customer it actually serves, and anything the sandbox sends is ruled out as the way to identify that customer. Base the choice on the identity that the sandbox itself has, for example its pod identity.